**Which custom callback paths are valid**

`/callback` works as a custom OAuth redirect path, whereas `/`, `/healthz`, `/api/callback` and `/callback.html` do not. The root path and `/healthz` are excluded by name, anything beginning with `/api` is ruled out, and so is a path whose end is a file name with an extension. A leading `/` on a plain path is required as well. These limits apply to the MCP Inspector web client's Callback path setting, saved as `oauthCallbackPath`.